A stage manager opens the allow page of a community-theater scheduling tool, gets called into rehearsal, and clicks the button an hour later. The tool redirects to Claude as usual, and the connection doesn't complete.

Time ran out. In connector sign-up with Claude (signing in with Claude is a beta service), Claude's authorization request lasts 30 minutes. Once your server has held it for more than 30 minutes, Claude refuses the redirect that would complete it.

The fix has two parts. When Claude's request first reaches your authorization endpoint, store the current time with it in the browser session. Before redirecting, compare that time with now. Under 30 minutes, redirect to Claude's `redirect_uri` with your authorization code and Claude's `state`. Past 30 minutes, send no redirect and ask the stage manager to connect again from Claude.